**Q: I assumed the iOS guide in the Zoom plugin was written purely from web docs and never checked against an actual SDK download. Is that right?**

No. The Meeting SDK iOS Guide in the partner-built Zoom plugin (GitHub repository anthropics/knowledge-work-plugins) states that a local package was checked as part of its validation. That package is `zoom-sdk-ios-6.7.5.33005`, and it came with `MobileRTCSample` and Objective-C sample presenters. The guide's validation snapshot lists this package check next to its documentation coverage and its API reference snapshot. `zoom-sdk-ios-6.7.5.33005` is the only package the snapshot names, so that is the build to keep in mind when comparing the guide with the SDK in your own project.